**Q: Our policy refers to a connector by URL and sets one tool to `ask`. Does Claude Desktop honor that in Auto mode? What about scheduled runs with nobody watching?**

For third-party deployments, which use the organization's own model provider, Claude Desktop v5.11492.0 (2026-11-12) settled this for connectors that the app itself connects to. In Auto and bypass modes, a tool set to `ask` shows the approval prompt, and it makes no difference whether the policy names the connector by name or by URL.

In an unattended scheduled run, that tool does not run unless a person approves it. A scheduled job that depends on an `ask` tool therefore needs someone to give the approval.